**Labelling the thinking and the answer in a Claude stream (Python)**

*I'd like my terminal app to print a small heading when Claude begins thinking and another when the actual reply begins. How can I detect those moments with the Claude API Python SDK?*

Watch for `content_block_start` events while iterating the stream. Each one marks the opening of a new content block, meaning one unit of the response such as thinking or text. Read `event.content_block.type` to learn which kind it is, for example `"thinking"` or `"text"`:

```python
with client.messages.stream(
    model="claude-opus-5-6",
    max_tokens=64000,
    thinking={"type": "adaptive", "display": "summarized"},
    messages=[{"role": "user", "content": "Analyze this problem"}]
) as stream:
    for event in stream:
        if event.type == "content_block_start":
            if event.content_block.type == "thinking":
                print("\n[Thinking...]")
            elif event.content_block.type == "text":
                print("\n[Response:]")
```